An ID prefix offers a quick sanity check when debugging tool approvals in Claude Managed Agents. The value that names the call being confirmed typically begins with `sevt_`, because it is the ID of the tool-use event seen on the stream. A value beginning with `toolu_` is the wrong identifier. Copy `event.id` from the tool-use event into the confirmation's `tool_use_id`, as in this TypeScript event object:

```ts
{ type: 'user.tool_confirmation', tool_use_id: event.id, result: 'deny' }
```